**Default credential lookup in `new Client()` (PHP) and `Anthropic::Client.new` (Ruby)**

`new Client()` in the PHP SDK and `Anthropic::Client.new` in the Ruby SDK find a Claude API credential on their own when none is passed. In the releases for API version `2026-10-21`, both take the first of these that is set:

1. `ANTHROPIC_API_KEY`
2. `ANTHROPIC_AUTH_TOKEN`
3. the profile named by `ANTHROPIC_PROFILE`
4. the workload identity federation variables
5. the active profile on disk

Ruby already used this order. For PHP it is a change, since earlier versions placed the active profile ahead of the federation variables.